**Give me the map, please: which URLs does a Claude Managed Agents integration POST to before any work happens?**

There are three, all under `https://api.anthropic.com`, in the beta enabled by the header `anthropic-beta: managed-agents-2026-04-01`:

1. `POST /v1/environments` creates an environment, including its type and network access.
2. `POST /v1/agents` creates an agent, which holds the model, system prompt and tools.
3. `POST /v1/sessions` starts a session and ties the other two together.

The session body points at the agent through `agent` and at the environment through `environment_id`:

```json
{
  "agent": { "type": "agent", "id": "agent_abc123", "version": 1 },
  "environment_id": "env_abc123",
  "async_tools": { "type": "enabled" }
}
```

The agent must already exist when you send the session request.